**Why a one-time Claude Tag job didn't retry**

*Q: I scheduled a one-off job in Claude Tag to work in a GitHub repo, and it failed once and just stopped. I thought scheduled jobs got three tries before giving up?*

The three-failure rule covers recurring jobs, and yours was a one-time job. In Claude Tag, a one-time scheduled job that can't reach its GitHub repository is disabled on the first failure. A recurring job behaves differently: it skips the run, retries on its next schedule, and disables itself after three consecutive failed runs spanning at least an hour. To find out what stopped your job, open the page for that routine (the name Claude Tag uses for a scheduled job), which shows why it was disabled.